Assumptions about how Claude will move through an Agent Skill's files are a poor basis for revising it on Claude Platform; watching real use is the recommended basis. If files get read in a surprising sequence, the layout might not be as intuitive as it seemed, a signal named an unexpected exploration path. If a reference to an important file goes unused, the link might need more explicit wording or a more prominent place, a signal named a missed connection.